Nothing is left for a customer to complete with Anthropic when they hold a direct agreement with a platform and appear on the Enterprise Frontier Safeguards (EFS) eligibility list. If the same customer is absent from the list, the platform's next move is a question to its account team at Anthropic. Some platforms have a step that comes before either outcome: applying any criteria that Anthropic approved for them in writing.